**Is there a typical default for connector access in Claude Enterprise? I don't want to overthink it.**

Yes. Most organizations make each connector read-only and scope it to the groups whose work lives in that system. A connector is Claude's link to another application, such as a wiki or ticket tracker, and read-only means Claude can fetch and search there but cannot change anything.

The exception has two conditions, and both must hold. A group's workflow clearly needs Claude writing into the system, and the risk owner, the person who signs off on data risk, is comfortable with it. If either condition is missing, read-only access scoped to the relevant groups is where most organizations land.